How long should a batch of same-prefix calls be held back so that they hit the Claude API prompt cache? Only until one lead request produces its first streamed token. Waiting for the lead's complete answer is unnecessary, and not waiting at all leaves every call at full price. With fifteen scoring prompts over one rubric, the app releases one, sees a token arrive, and releases the other fourteen as cache readers. That sequence is the staggered fan-out pattern.